On vacation in Lisbon, a high school teacher from Ohio opens Claude to check his spending and finds that the menu entry he uses at home is gone. He worries his banks were disconnected.

They weren't. Personal Finance is a US-only beta, so outside the US, or on a VPN that connects from another country, it doesn't appear until he's back. His banks stay linked in the meantime.

If "Personal Finance" were missing from the sidebar or side menu at home, he would check other causes. The plan has to be Pro, Max, or Ultra. He must be in his personal account, not a Team or Enterprise account. The app may need an update. Because the rollout is gradual, the feature may also not be on for an account yet.